**Filling in a feature matrix: what goes in the ZDR column?**

*Q: I keep a table of Claude Platform features, and one column tracks zero data retention. For streaming thinking summaries, should I write a flat "yes"?*

Write "eligible" and add a footnote. Streaming thinking summaries, the feature that sends a summary of Claude's reasoning as it arrives when `display` is `"summarized"` in the `thinking` parameter, is eligible for zero data retention (ZDR). The footnote is needed because restrictions apply to Covered Models. An unqualified "yes" would drop that exception, so the accurate cell reads along the lines of "ZDR eligible, with restrictions for Covered Models."